# Worked Example: Applying the Claude Code Action Configuration Practices

A team is adding Claude Code Action, the GitHub Action published as `anthropics/claude-code-action`, to a repository that builds with npm. Three recommendations from the action's FAQ shape the workflow file.

**Permissions.** The FAQ advises always stating permissions explicitly in the workflow file. The team uses the default GitHub App authentication, which requires `id-token: write`, so the block reads:

```yaml
permissions:
  contents: read
  id-token: write # Required for OIDC authentication
```

**The API key.** According to the FAQ, an API key should live in GitHub Secrets and never be hardcoded. The team stores its Anthropic key as a secret named `ANTHROPIC_API_KEY` and references it from the step, so the key's value never appears in the file.

**Tool permissions.** The FAQ also recommends being specific about tools and enabling only what is necessary through the `claude_args` input. Claude's tasks in this repository involve npm and git commands, so the team allows those two command families with `--allowedTools` and adds no others:

```yaml
- uses: anthropics/claude-code-action@v1
  with:
    anthropic_api_key: ${{ secrets.ANTHROPIC_API_KEY }}
    claude_args: |
      --allowedTools "Bash(npm:*),Bash(git:*)"
```

That rule lets npm and git commands run without asking. In auto mode, the default, a safety review decides any Bash command that no allow rule covers and can block it. With `--permission-mode acceptEdits` or `default`, most Bash commands are denied unless they are allowed.